**The early first call to the advisor tool**

An early first call is one of two timings that make Claude's advisor tool (beta, type `advisor_20260301`) pay off on coding and agent tasks. It happens after the executor, the faster model doing the work, has placed a few exploratory reads in the transcript for the advisor model to see. The payoff has a condition: the tool yields higher intelligence at similar cost when it lowers the total number of tool calls and shortens the conversation.